**Q: How should I refer to my organization's Default Workspace when exchanging a federated token for the Claude API?**

Use its tagged ID, the `wrkspc_...` value, as you would for any other workspace. In Workload Identity Federation (WIF) on Claude Platform, that ID goes in the `workspace_id` field of the `POST /v1/oauth/token` body, or in `ANTHROPIC_WORKSPACE_ID` when the Anthropic SDK does the exchange.

You may run into scripts that send the literal word instead:

```json
{ "workspace_id": "default" }
```

The literal `default` does select the Default Workspace, in both the field and the variable, but it is deprecated. Write the real ID in new configuration and replace `default` where you find it:

```json
{ "workspace_id": "wrkspc_..." }
```